**When your organization isn't allowed to make a Claude Tag change**

Some changes to Claude's setup in Slack are refused because of the organization making them. An organization that uses zero data retention, for example, can be blocked from a change that it sends through the Claude Tag API, the beta API for organizations on a Claude Enterprise plan. Zero data retention is one possible reason rather than the only one. The response identifies this situation with the code `compliance_configuration_restricted` in the `error.details.error_code` field.